PollSpawnHints failures in a Claude Code self-hosted environment (public beta, Team and Enterprise plans) accumulate in `claude_code_self_hosted_orchestrator_poll_errors_total`, a counter served by the orchestrator, the process that launches runners for queued sessions. A nonzero rate on any pod satisfies this Prometheus expression:

```
sum by (pod) (rate(claude_code_self_hosted_orchestrator_poll_errors_total[5m])) > 0
```

The sample rule that raises a `warning` after the expression holds `for: 2m` is `ClaudeOrchestratorPollErrors`. Its values are initial ones, meant to be adjusted to fleet size and SLOs.